On a whiteboard at a solar-proposal software company, an architect has drawn all installer clients feeding into one shared pipe to Claude on Amazon Bedrock. A colleague asks what happens to everyone else if a single installer's usage becomes a problem.

For a company offering Enterprise Frontier Safeguards (EFS) as a platform, the drawing has to change. Every end customer that uses EFS gets two linked pieces:

- its own Bedrock project, inside the platform's AWS account
- its own user profile, inside the platform's Anthropic organization

The user profile is what identifies the end customer to Anthropic. With each project linked to one profile, Anthropic can isolate an issue with one installer from the others. Ten installers on EFS therefore mean ten projects and ten profiles. EFS is on for each of those projects and off for the AWS account.